Code that compares the raw text of Claude's tool inputs against an expected string can start failing when it runs with a newer Claude model. Tool inputs are the arguments that Claude supplies when calling a tool through the Claude API. The cause of such failed comparisons is a JSON escaping difference between model versions, which affects how Unicode and forward slashes are written in the serialized input.